A finance lead at a furniture retailer wants the top of her weekly report to show total revenue as one large number, with a small note underneath saying whether it rose or fell. The `/build-dashboard` skill in the data plugin of Anthropic's knowledge-work-plugins GitHub repository supplies an HTML template for this, called a KPI card (a tile for one headline metric):

```html
<div class="kpi-card">
    <div class="kpi-label">Total Revenue</div>
    <div class="kpi-value" id="kpi-revenue">$0</div>
    <div class="kpi-change positive" id="kpi-revenue-change">+0%</div>
</div>
```

The outer `kpi-card` div holds three children: the label, the value and the change note. The change note's id is the value's id with `-change` appended. That naming matters because the skill's `renderKPI` function finds the note with `document.getElementById(elementId + '-change')`, so `kpi-revenue` pairs with `kpi-revenue-change`.